Gradle and permissions on Android, and the Podfile and framework setup on iOS, are what need attention when preparing a React Native app for the Zoom Meeting SDK. The partner-built Zoom plugin for Claude, in anthropics/knowledge-work-plugins, spells this out in its Meeting SDK React Native setup guide: add the Zoom Meeting SDK dependency in gradle plus the required permissions, and align the iOS Podfile and frameworks with package expectations. These are the platform prerequisites of `@zoom/meetingsdk-react-native`.